**Can the API discard thinking from reinserted turns for me?**

*Setup: Claude API, a model with preserved thinking, compaction at a token threshold. After it compacts I pause and put the last three turns back. I'd rather not write a filter for thinking blocks.*

Yes. Thinking in turns you reinsert after threshold compaction doesn't carry over on models with preserved thinking, and there are two ways to handle it. One is stripping the thinking from those turns yourself. The other is letting the API drop it with this setting:

```
prefix_mismatch_behavior: "drop_block"
```

Either way the thinking is gone; the setting only saves you the filter. If the kept turns must retain their thinking, use compaction on demand, which allows that under specific conditions. Both compaction kinds are beta features.